An intern at an architecture firm has a chat bot running on his laptop and wants to try it with real Zoom messages before deploying it anywhere. Zoom needs a web address that it can call. The Zoom Team Chat chatbot setup guide in the Zoom plugin (`anthropics/knowledge-work-plugins`) uses ngrok, a tool that exposes the local server at an HTTPS URL.

```bash
# Install ngrok
npm install -g ngrok

# Start your server
node server.js

# In a new terminal, expose with ngrok
ngrok http 4000
```

The number 4000 is the example server's default port. The ngrok command goes in a new terminal, separate from the running server. He then copies the HTTPS URL that results, which the guide illustrates as `https://abc123.ngrok.io`. In Zoom Marketplace, that URL with `/webhook` added becomes the Bot Endpoint URL. If the bot doesn't respond, the guide says to check that ngrok is running and the URL is correct.